A translation-memory tool for a comics publisher keeps a compatibility sheet, and one cell is blank: which Claude API version do the Ruby calls use, and how would the team reach `2026-10-21`? The developer has looked through the app's settings and found nothing.

Every request to the Claude API uses an API version, and with the Anthropic Ruby SDK the answer follows from the installed gem. Requests use the API version that was current when that major version of the SDK was released. Moving to a new API version is done by upgrading to a new major version.

Version 2.0.0 of the `anthropic` gem is the first to use `2026-10-21`. If the tool is on an earlier major version, the step forward is upgrading to 2.0.0. Updates that stay within one major version leave the API version unchanged.